Receiving raw frames from the Zoom Video SDK on Windows takes a class that derives from `IZoomVideoSDKRawDataPipeDelegate` and supplies these two overrides:

```cpp
void onRawDataFrameReceived(YUVRawDataI420* data) override;
void onRawDataStatusChanged(RawDataStatus status) override;
```

The first is called with frame data and the second with a `RawDataStatus`. The header for such a class pulls in `zoom_video_sdk_interface.h` and `zoom_sdk_raw_data_def.h` and places the `USING_ZOOM_VIDEO_SDK_NAMESPACE` macro ahead of the class declaration. In the Raw Video Capture example of the partner-built Zoom plugin, the class written this way is named `RawVideoCapture`.